Managing which service accounts belong to a workspace takes five operations in the Claude API: listing the members, creating one, getting one, updating one and deleting one. The beta organization API provides an endpoint for each:

```
GET    /v1/organizations/workspaces/{workspace_id}/service_accounts
POST   /v1/organizations/workspaces/{workspace_id}/service_accounts
GET    /v1/organizations/workspaces/{workspace_id}/service_accounts/{service_account_id}
POST   /v1/organizations/workspaces/{workspace_id}/service_accounts/{service_account_id}
DELETE /v1/organizations/workspaces/{workspace_id}/service_accounts/{service_account_id}
```

In that order, these are List, Create, Get, Update and Delete Service Account Workspace Member, which together form the workspace Service Accounts endpoints.